VCL scope violations, incorrect placement of the Vary header, a missing `local_server` configuration and deprecated syntax are common pitfalls in Fastly projects, according to Fastly. The company's listing in the Claude plugin marketplace says a coding agent is helped to avoid them by consulting curated reference documentation, which comes with every skill in the Fastly Agent Toolkit.